**Starting an MCP event poll from the present moment**

A client that begins polling for MCP events and wants no history asks the server to start from now. The first reply contains no events and supplies a fresh position marker, a server-defined string such as `"historyId_99842"`. The client treats that marker as opaque, saves it, and returns it with the following poll. In SEP-3415 (MCP Events extension, Final, created 2026-10-05) the marker is the `cursor` field of `events/poll`, and the start-from-now request is written `"cursor": null`.